A freelance developer has been hired by a tutoring company to automate its Zoom account from a server and react to events as they occur. He has installed the Zoom plugin for Claude and wants to know which parts of it to lean on, and in what order.

The plugin, a partner-built entry in Anthropic's knowledge-work-plugins repository, answers this in its guide "Server-to-Server OAuth With Webhooks." It lists three skills in order:

1. **zoom-rest-api**, for making server-side API calls using Server-to-Server (S2S) tokens.
2. **zoom-oauth**, for correctly minting S2S access tokens with `account_credentials`.
3. **zoom-webhooks**, for receiving events, handling URL validation and verifying signatures.

The first two skills cover his outgoing calls to Zoom and the tokens those calls need. The third covers the events Zoom pushes to his endpoint, which the guide treats as a separate authentication plane.